"Which bills are coming due?", "What have we paid, and to whom?" and "Which payments are waiting for approval?" are the kinds of questions a user can put to Claude in everyday wording when the account that holds the answers is connected. Upcoming bills, past payments with their recipients, and pending approvals all become visible this way through Melio, a plugin on the Claude marketplace that links a Melio account to Claude.